The Lisbon branch of a moving company has switched to a different quoting system, so Claude should stop using the old estimate tools in that branch's Slack channel. The developer wants a short Python script for it.

Those tools reach the channel through a Claude Tag Bundle (a named set of access), and the link between Bundle and channel is a Bundle target. Deleting the target detaches the Bundle. The Claude Tag API is a beta for Claude Enterprise organizations only, and the Enterprise Admin API key in `ANTHROPIC_API_KEY` needs the `write:claude_tag` scope.

```python
client = anthropic.Anthropic()

deleted_target = client.beta.organization.claude_tag.bundles.targets.delete(
    "btgt_011CZkZpBv9yQd6wKhAr8MnU1CZkZwPd5fSj8tMxUr3ZcH",
    bundle_id="capp_011CZkZjLP1cWxj5EtMmdgbq",
)

print(deleted_target.bundle_target_id)
```

A response of type `bundle_target_deleted` confirms the deletion of this one target and no other. Any remaining attachment, such as one on the workspace, still gives Claude the access, and running sessions might keep the Bundle's plugins and instructions.